**Looking at the egress lockdown in the claude-cookbooks Kubernetes example for the Agent SDK, it seems a compromised agent could still leak data over DNS. Am I reading that correctly?**

Yes. Anthropic's README acknowledges that the example has no DNS-level egress control. The NetworkPolicy blocks outbound traffic from agent pods except to the egress proxy on port 443 and to DNS on port 53, and port 53 stays open to any resolver. That choice keeps node-local DNS caches working, but it leaves DNS tunneling, meaning data smuggled out inside DNS traffic, as a residual exfiltration channel.

You can narrow it under one condition. If your cluster talks to kube-dns/CoreDNS directly, a note in `manifests/network-policy.yaml` shows how to tighten the DNS rule.